`search_result` blocks, the format for handing Claude your own citable text, are supported by two APIs on Claude Platform, and each API sets its own placement rule:

- **Messages API:** a block may go in a tool result or directly in a user message.
- **Managed Agents:** a block is accepted only in a tool result.

Tool results are therefore the placement that both APIs share, and the user message placement belongs to the Messages API alone.